**Q: My cron scripts call Claude with raw HTTP and then reshape the output with a chain of pipes. It's getting ugly. Is there a better tool, and where do I find it?**

Try `ant`, Anthropic's official command-line tool for the Claude API. It is built for shell scripting as well as interactive use, and it has two features that speak to your situation: typed flags and response transforms. The CLI is published through the releases of the GitHub repository `github.com/anthropics/anthropic-cli`, and its latest version is `2.24.0`. Note that the repository is named `anthropic-cli` while the tool is called `ant`. As with Anthropic's client SDKs, your script still sends each request and handles each response itself.